**Requests fail behind a proxy that asks for credentials**

No sign-in prompt appears, and requests fail, when Claude Desktop on 3P sits behind a proxy that demands a username and password. The app cannot ask for them, and neither can the Claude Code engine it runs or the server of the built-in GitHub connector. Something on the device has to authenticate in their place, with the OS proxy settings or `egressProxyUrl` (honored from version 1.44121.1) aimed at it. That role is filled by a local forwarding proxy, for example Px or Cntlm.